**Q: I thought cloud sessions in Claude Code ignore plugins that are checked into the repo. Is that still true? Ours live under `.claude/skills`.**

No. Claude Code 2.1.335 (December 3, 2026) added support for cloud sessions loading the plugins and mods found in a repository's `.claude/skills` folder.

One warning shipped with the change. A hook that reaches out of its own plugin's folder using `../` fails in a cloud session, and that failure can block shell commands. Before relying on the plugins in your repository's `.claude/skills` in the cloud, look through their hooks for paths containing `../` that lead outside the plugin's folder. If shell commands are blocked in a cloud session, such a hook is a possible cause.